Several agents are updating a museum's collection records, and the developer responsible has two worries. She wants the pieces of the job to move forward at the same time on the same files, and when one record comes out wrong she needs to know which agent handled it. Multiagent orchestration in Claude Managed Agents, which Anthropic announced in public beta on May 6, 2026, addresses both points.

A lead agent splits the job and passes each piece to a specialist, an agent with its own model, prompt, and tools. The specialists work in parallel, and they do so on a shared filesystem. To follow the work, a developer can trace which agent did what in the Claude Console. For the faulty record, the Claude Console is where she would look to find the specialist involved. The feature is available under the `managed-agents-2026-04-01` beta header.